A developer pasted a library's documentation address into a Cowork task on his laptop. Claude moved through several subpages on its own, then paused at a link to an outside blog and requested permission.

The pause follows a rule of **Manual** mode. Claude fetches without asking the links it finds on a page it already fetched, but only those that lead to the same site as the address it fetched. The blog is on another site, so Claude asks first.

A redirect removes the allowance. Had the pasted address redirected to another site, none of the links on that page would have been fetched without asking.

This is the behavior of the latest Claude Desktop version for tasks on your computer. Earlier versions and cloud tasks can differ, not every account has the prompt, and deployments with an organization's own model provider follow admin settings.